**I was going to give Zoom my server's public IP address as the webhook URL. That works as long as it's reachable, doesn't it?**

It doesn't. The webhook server example in the partner-built Zoom plugin (`anthropics/knowledge-work-plugins`) says the endpoint needs a fully qualified domain name (FQDN), not an IP address. That is one of five requirements it lists for a deployed Zoom webhook endpoint:

1. The endpoint uses HTTPS, because Zoom only sends to HTTPS endpoints.
2. The URL is publicly accessible.
3. The server supports TLS 1.2+ with a valid certificate from a Certificate Authority (CA).
4. The address is a fully qualified domain name rather than an IP address.
5. The server responds within 3 seconds.

Being reachable covers only the second requirement.